An agent interface may go quiet between tool calls after a move to Claude Sonnet 5.6 on the Messages API. This affects code coming from Claude Sonnet 5.5 with `between_tools`, its setting for turning thinking off. It also affects code coming from Claude Sonnet 5, Sonnet 4.6, Sonnet 4.5, Sonnet 4, Haiku 5.5 or Haiku 4.5, where the notes arrived as `text` blocks. On Claude Sonnet 5.6, a note exceeding a sentence or two travels in a `thinking` block that is empty by default. The missing notes are called progress updates.